Spelling out cost in more detail is the adjustment to try when Claude Fable 5.2 keeps delegating too much, and the change should be tested. Anthropic compared a short version with a longer, cost-centered one at `high` effort, and the longer text cut the subagent count roughly in half. The text in question is the subagent tool's description, which should cover a subagent's added cost to the session, the cases where delegation is and isn't worth it, and how to brief a started subagent.